Six helper jobs have a ready-made sub-agent in the Agent SDK workshop breakouts (`anthropics/agent-sdk-workshop`, Python). Gathering info on a focused question goes to `researcher`, and fact-checking specific claims goes to `verifier`. Long content is condensed into key points by `summarizer`, while rough notes become clean prose through `writer`. Categorizing or routing items is the role of `classifier`, and stepping through a checklist is the role of `procedure_runner`. Each one runs on haiku, and a breakout enables the ones it wants in the `SUBAGENTS` list of `config.py`.

```python
SUBAGENTS = ["classifier", "summarizer"]
```